# Copy review: the post-approval screen of a Linked billing app

A product team submitted this text for an app that uses Linked billing, the Claude Platform OAuth beta feature in which a customer's Claude organization pays for the app's Claude API requests:

> "Almost done! Check your inbox for Anthropic's confirmation. If you ever disconnect, we'll be notified right away."

**Sentence two promises an email that may not come.** Anthropic's linking email goes out when the app's back end exchanges the code after the customer approves. A customer who approves while already linked gets nothing, and neither does one whose code is never exchanged. Beyond that, Anthropic doesn't guarantee sending or delivery, and some organizations get no emails whatsoever. The app should confirm the link on its own screen once the exchange succeeds.

**Sentence three is false.** A customer's unlink reaches the developer through no webhook event and no email. The app learns of it only by its own means, so engineering has to pick how often to check whether customers remain linked, and the copy shouldn't imply instant awareness.

**One message is missing.** Whenever the app unlinks a customer, the app itself should say so, and the team needs text for that case.

Suggested replacement:

> "Your Claude organization is now linked. Members with the Admin or Billing role can manage or unlink this app on the Linked platforms page in the Claude Console."

Pointing to Linked platforms matches Anthropic's own linking and unlinking emails, which link to that same page.